**Q: Nothing to block yet. Should I leave `deniedPluginMcpServers` out of our Claude Desktop on 3P config or set it to an empty list? Any difference for Code sessions?**

There's no difference. `deniedPluginMcpServers` is the key whose entries Claude Desktop turns into a `deniedMcpServers` list in the Claude Code managed policy for Code sessions. When the key is unset, or its list is empty, the app sets no `deniedMcpServers` list at all.

Don't carry that logic over to `allowedPluginMcpServers`, where an empty list admits no MCP server from marketplace or user-installed plugins. When you add deny entries later, check their format: a value that isn't a list, or an entry the app can't read, produces a `deniedMcpServers` list holding only `*`, which matches every URL.